**`relaunchEnforcementHours`: new path in the nested served format**

`relaunchEnforcementHours` changed location in a breaking change in Claude Desktop v1.46388.1 (2026-09-04). In the nested served format it moved from `bootstrap.relaunchEnforcementHours` to `lifecycle.relaunchEnforcementHours`. That release stopped reading the old path, and earlier releases do not read the new one, so the value has to be moved under `lifecycle`. The MDM or flat key name did not change.

```json
{
  "lifecycle": {
    "relaunchEnforcementHours": "<integer>"
  }
}
```